**Before I add `acme/web` to our Claude Tag Bundle, is there anything to check on the GitHub side? First time doing this.**

Check two things. The repository has to be in a connected GitHub organization, and Claude's GitHub App has to reach it there. Both conditions apply to every repository that you add to a Bundle through the Claude Tag API (beta, Claude Enterprise organizations only).

The reason is how access works: Claude gets to repositories through its GitHub App, which is installed in the connected GitHub organization, and that installation determines which repositories the App reaches. For `acme/web`, confirm that `acme` is connected and that the installation there reaches `acme/web`. Then send the Bundle's full list with the new entry included.